**cosign as the gate before an MCP tunnel install**

cosign is the tool that verifies a Claude Enterprise MCP tunnel release, and its result decides whether you may proceed. A Helm chart or container image that fails the check must be neither installed nor run. Two errors have fixes you can try yourself: `tuf refresh failed` and `no signatures found`. Report any other error that cosign prints to your Anthropic account team, and do the same if `no signatures found` persists after its checks.